**`thinking_tokens` as a before-and-after measure (Claude API)**

`thinking_tokens`, found at `usage.output_tokens_details.thinking_tokens` in a response, counts the output tokens spent on thinking. It is the number to compare when costs rise after a model switch. Claude 5 and later models think by default, and thinking is billed as output, so code built for a model with thinking off by default begins to pay for it. Record the value, lower effort, and record it again. In Python:

```python
print(response.usage.output_tokens_details.thinking_tokens)
```